A warehouse label-printing tool in C# asks the Claude API to shorten product names. Its developer wants one place that marks a job "needs attention" for any client-side rejection, and his first draft is a helper that tests the exception against a hand-kept list of types.

The Anthropic C# SDK already provides that grouping. Every 4xx exception class, such as `AnthropicBadRequestException` (400) or `AnthropicNotFoundException` (404), also inherits from `Anthropic4xxException`, so one clause replaces the list.

Status 429 is in the 4xx range too, and it is normally retried (except when a monthly spend cap caused it), so its class belongs in an earlier clause:

```csharp
try
{
    // call the Claude API
}
catch (AnthropicRateLimitException e)   // 429
{
    // back off and retry
}
catch (Anthropic4xxException e)         // other 4xx
{
    // mark the job as needing attention
}
```